An answer about contracts can go wrong by asserting a superseded term as current. Contract Reasoning, a skill in Anthropic's Claude for Healthcare plugin (experimental), addresses this by resolving supersession at the point where the amendment chain can be seen: a whole amendment family goes into one extraction call, in place of a separate call for each document. The sweep script `sweep.mjs` does this when given the `--groups` option.